The Claude for Small Business plugin, which runs in the Claude Cowork desktop app, can put its workflows on a schedule. Each workflow can be set to run at times that the owner chooses. One example is `/monday-brief`, a one-page weekly business summary, which runs at the same time every Monday when it is set to "weekly" during setup.